**Q: My machine still has Visual Studio 2019. That should be enough of an IDE to build the Zoom Video SDK Windows samples, shouldn't it?**

Yes, Visual Studio 2019 qualifies. The samples reference in the Zoom plugin for Claude accepts either Visual Studio 2019 or Visual Studio 2022. The IDE is only one of three prerequisites it names, though. You also need the Windows SDK at version 10.0.19041.0 or later, and you need the Zoom Video SDK itself, which you download from the Marketplace. With all three in place, you can build the official samples from https://github.com/zoom/videosdk-windows-rawdata-sample.